Making an inventory of every bash command, file operation and tool reference shows an enterprise reviewer what an Agent Skill has Claude do. The reviewer also watches for `../` traversal, wide glob patterns and paths that leave the Skill's directory, since these might reach data that was never meant to be accessed. Both concerns are rated Medium, under the indicators tool calls and filesystem access scope.